**Pairing session: a C# reconciliation that stops too early**

Two developers are reading a check that compares a Usage and Cost Analytics API report grouped by project (beta, header `analytics-usage-cost-2026-08-24`) with its total, meaning the same request without group-by values.

```csharp
bool refreshedBetweenRequests = report.DataRefreshedAt != total.DataRefreshedAt;
```

**Ines:** Every response has `DataRefreshedAt` beside `Data`. If the two differ, the data was refreshed between my requests, so I send both again.

**Marek:** Agreed. What happens when they're equal and the sum is still well off?

**Ines:** I log it as a bug in my arithmetic.

**Marek:** There are two more steps. Confirm that you read every page of the report. If you did, resend both requests anyway, because results can change from one page to the next.

**Ines:** Wouldn't page three show a newer timestamp then?

**Marek:** No. Each page repeats the timestamp from the first page, so a change partway through is invisible in that field.

**Ines:** The Go team wants to copy this check. Are the names the same?

**Marek:** C# and Go share `DataRefreshedAt`, `Data`, `ClaudeProjectID` and `Tags`. Java and PHP use `dataRefreshedAt`. The project field is `claudeProjectId` in Java and `claudeProjectID` in PHP, against `claude_project_id` in the raw API.

**Ines:** I also have to count the rows without a project. What will those look like for them?

**Marek:** In Go, an empty `ClaudeProjectID` is `""`, while empty `Tags` is `nil`, so they need two different tests. Python gives `None`, Ruby gives `nil`, and Java gives `Optional.empty()` for either field.